Reviewing a plan for an email app, a frontend developer cannot tell whether an added call points at a component still to be written or at one already in the codebase. The `doc-calls` block of the html-plan plugin, which draws changes as call trees, settles this with bold. Wrapping a name in `**bold**` says the symbol is new. A `+` row with no bold is a new call to something that already exists.

Each row ends with `@ path:line`, and a short remark can follow as `-- one clause` when one is needed. A blank line begins a new entrypoint, so separate trees can share one block.

```
+   <**SendLaterMenu**/>    @ web/src/composer/SendLaterMenu.tsx:12
+     POST /api/scheduled   @ web/src/api/scheduled.ts:9
-   legacyQueue(message)    @ web/src/composer/queue.ts:30   -- no longer used
```

Here `SendLaterMenu` is new, while the POST row calls something that exists.